The `ANTHROPIC_LOG` variable takes `info` or `debug` to produce logs from the Anthropic Java SDK, the Java library for the Claude API. It is set in the environment. The value `info` enables logging, and the value `debug` gives more verbose logging than `info` does.

```bash
export ANTHROPIC_LOG=info
```